**Briefing: time estimates in Claude Opus 5.6 and Claude Sonnet 5.6**

*What was announced.* Anthropic posted an entry titled "Better time estimates in Claude Opus 5.6 and Claude Sonnet 5.6" to its claude.com changelog on December 21, 2026. The entry said that both models now gave more realistic estimates of how long their own work would take. It was filed under the Engineering department and the API account type.

*What a time estimate means here.* The estimate in question is the model's own prediction of the duration of its work. The improvement concerns work that Claude Opus 5.6 or Claude Sonnet 5.6 performs itself.

*How it works.* The mechanism is a piece of text. A system prompt is the set of instructions and context that a model receives ahead of the conversation. The API adds a short note to that system prompt, and the note tells Claude Opus 5.6 and Claude Sonnet 5.6 about how fast they write. According to Anthropic, having this information brings their estimates closer to the actual time that the work takes.

*Where it applies.* The note is turned on for the Claude API and for cloud platforms.

*Summary.*
- Date: December 21, 2026
- Models: Claude Opus 5.6 and Claude Sonnet 5.6
- Mechanism: a short system prompt note about writing speed, added by the API
- Availability: on for the Claude API and cloud platforms